Change of control, consent requirements and exceptions are the points to look at in a contract's assignment clause. Where governing law and dispute resolution are concerned, the review looks at jurisdiction, venue and the choice of arbitration vs. litigation. Term and termination brings five points: duration, renewal, wind-down, and termination both for convenience and for cause. Anthropic's Legal Productivity Plugin lists these as key review points in its review-contract skill.